Podcast hosts use a tool that generates a homepage for their show. Many click "regenerate" hoping for a fresh look and get something close to the first attempt. The developer's old habit was to raise `temperature`, which Claude Sonnet 5 does not accept; setting it returns a 400 error.

For meaningfully different design directions from run to run, the recommended approach on Claude Sonnet 5 is to have the model offer options before it builds anything:

```text
Before building, propose 4 distinct visual directions tailored to this brief (each as: bg hex / accent hex / typeface, plus a one-line rationale). Ask the user to pick one, then implement only that direction.
```

This step breaks the model's default visual style and hands the decision to the user. The host sees four directions, each with a background color, accent color, typeface and short reason, and Claude Sonnet 5 implements the selected one.